**Q: Honestly, `oneOf` and `anyOf` look like a pain to parse in an MCP client. Did anyone raise that when MCP moved to JSON Schema 2020-12?**

They did. SEP-1613, the Model Context Protocol (MCP) proposal created 2025-10-06 that made JSON Schema 2020-12 the default dialect for embedded schemas, acknowledged some concern about parsing complexity with advanced features like `oneOf` and `anyOf`. The concern came up in the discussion of SEP-1330, the related proposal on elicitation enum schemas.

SEP-1613 answered that these features are part of the JSON Schema standard and are well supported by mature validator libraries. Its suggestion was that implementations balance standards compliance with their parsing needs by relying on well-tested JSON Schema validation libraries. The SEP is Final and kept as a historical record; the current MCP specification is authoritative.